**Q: I saw Bold Security in the list of tools that connect to Claude. I assumed it only watches what employees do. Does it cover AI agents too?**

It covers both. Bold Security prevents sensitive data from being misused by users or by AI agents, and it applies that protection in real time, directly on the endpoint (the user's device). Bold Security is one of the available integrations built on the Claude Compliance API, which security and compliance platforms use so teams can monitor Claude activity in tools they already run. That API is offered to Claude Enterprise plans and Claude Platform customers. On Claude Enterprise, the Primary Owner enables the API, you create an access key, and you connect using the Bold Security setup guide. Claude Platform customers contact their Anthropic sales team.